**Q: My connector's tool takes PDFs from Claude. What should I send back when the user is over quota and I can't take the file?**

Refuse on the first call. With the experimental MCP File Uploads and Downloads extension (`io.modelcontextprotocol/files`), Claude calls your tool twice, and the first call carries the file's details. If your server can't take the file, return a result with `resultType` `"complete"`, `isError: true`, and a sentence in `content` that the user can act on, such as a request to free up space.

Also refuse a call in which two files have the same `id`, or in which a file has `data` that you don't accept. In Python with `mcp` 2.3.0, include a valid `content` list. Without one, the SDK can drop `isError`, and the refusal looks like a success.